A publisher of board games has a tool that checks its translated rulebooks for contradictions. It was built on Claude Sonnet 4.6, and an earlier maintainer wrote code that cuts each rulebook into small pieces and stitches the answers back together. The new maintainer wonders whether all that cutting is necessary.

For most rulebooks it is not. Claude Sonnet 4.6 has a context window (the amount of input it can take in) of 1M tokens, and it can produce up to 128K output tokens. A long rulebook and its expansions can go in together, so rules that conflict across chapters sit in the same request.

Claude Sonnet 4.6 also supports adaptive thinking, `thinking: {type: "adaptive"}`, which is the recommended thinking mode for this model. It is a previous-generation Sonnet; the current Sonnet is Claude Sonnet 5.6 (`claude-sonnet-5-6`).